**Comparison: Claude Sonnet and Claude Haiku tool prompt sizes for a request router**

Suppose a support desk classifies incoming tickets with one small tool and short messages. In such requests, the system prompt that the Claude API adds automatically to enable tool use can be a noticeable share of the input. The count depends on the model and on `tool_choice`, where `auto` is grouped with `none` and `any` is grouped with `tool`.

| Model | `auto` or `none` | `any` or `tool` | Difference |
| --- | --- | --- | --- |
| Claude Haiku 5.5 | 286 | 406 | 120 |
| Claude Haiku 4.5 | 496 | 588 | 92 |
| Claude Sonnet 5.6 | 285 | none listed | n/a |
| Claude Sonnet 5.5 | 286 | none listed | n/a |
| Claude Sonnet 5 | 354 | 474 | 120 |
| Claude Sonnet 4.6 | 497 | 589 | 92 |
| Claude Sonnet 4.5 | 496 | 588 | 92 |
| Claude Sonnet 4 | 313 | 315 | 2 |

All figures are tokens and assume that the request provides at least one tool. Sonnet 4.5 is retired except on Amazon Bedrock (bedrock-runtime), and Sonnet 4 is retired except on Claude Models on Google Cloud (Google managed).

Three patterns stand out. Haiku 4.5 and Sonnet 4.5 have identical counts. Haiku 5.5 needs 210 fewer tokens than Haiku 4.5 under `auto`. Wherever a model has both counts, the `any`/`tool` one is higher.

The table leaves out the ticket text and the tool's own name, description and schema. For an estimate of the whole input, tools included, run the request through token counting. That feature also handles models that have no published tool use system prompt count.